A `PreToolUse` hook in a Claude Code subagent runs a check on a tool call and can block it. It suits cases that call for finer control than the subagent's `tools` frontmatter field offers. The `tools` field lists which tools the subagent may use, such as Bash. The hook goes further and looks at the particular command sent through Bash. The `db-reader` example keeps Bash available and uses such a hook to stop commands containing SQL write keywords.